Rework is the cost of letting Claude start editing code with no plan, Anthropic says in "Using CLAUDE.md files: Customizing Claude Code for your codebase" (November 25, 2025). Three risks are named: a solution that misses requirements, the wrong architectural approach, and changes that break functionality that already worked. To get Claude Code to think before acting, the guide's remedy is to define standard workflows for each type of task in the project's CLAUDE.md file.